**The failed-start error banner in the Claude Code VS Code extension**

The error banner that Claude Code's VS Code extension shows after a failed start was improved in version 2.1.336, released December 3, 2026. Try again was made to show after more failures. The error text began naming the fix when a program or wrapper was missing, and the keyboard was returned to the message box.